**A conversation about capping workflow costs**

*Two engineers who run self-hosted Claude Managed Agents discuss dynamic workflows (beta), in which an agent writes a script that starts many agents and the server executes it as a workflow run.*

**Priya:** How big can one run get if we change nothing?

**Tom:** By default it can start 1,000 agents and last about a day. That's why our clients should set a session budget on each session whose agent has workflows. The amount is in cents, so "500" means $5.

**Priya:** Then a $5 budget holds the run to $5.

**Tom:** It doesn't. When the session reaches its budget, each agent that is running still finishes its current model request. A run can end up costing several times a small budget.

**Priya:** Why does a session budget apply to the run's agents at all?

**Tom:** They run as threads of the same session. An agent that the script defines even has the session agent's tools, credentials and permission policies, while the script itself is kept away from credentials and the network by its interpreter.

**Priya:** How do we shrink the overrun?

**Tom:** Let fewer agents work at once. `workflows.max_live_threads_per_run` limits that for each new run, and `workflows.max_live_threads` limits it across all of a session's runs. We lower both.

**Priya:** And if the runs themselves are too large?

**Tom:** That's a third key, `workflows.max_agents_per_run`, the number of agents each new run can start.

**Priya:** Where do these go?

**Tom:** In the server's settings file. After editing it, we have to apply the change.